**Nudging Claude Sonnet 5.5 to speak up, and knowing when to stop**

Two or three nudges is the limit when a Claude Sonnet 5.5 tool-calling turn stays quiet, because the model can read repeated harness text after tool results as a possible prompt injection. Your harness, the code driving the loop, sends a nudge once several steps in a row (say five) pass with no user-facing text or progress update. It might read: "The user hasn't heard from you in a while: say in a few words what you're doing, then continue." It goes after the latest tool results and applies to one turn, delivered as a turn-scoped system message, a beta feature.